A contractor migrating a client's tooling to TypeScript decides to check types during translation instead of afterward. He skipped the configuration step earlier, and he wonders whether it matters now that he plans to loosen the restrictions anyway.

It matters. In the Claude Code Migration Kit, folding Step 4 (Compile) into Step 3 (Translate everything) is called dissolving, and it is done as an edit to the installed `.claude/settings.json` at the gate, the sign-off point between phases. The edit removes the typecheck denies, the configured bans, so that the loop may run the typechecker.

If that file was never installed, there is nothing to edit, and the dissolve silently proceeds with no guardrails at all. One early run did exactly that, end to end. The contractor should copy `templates/settings.json` to `.claude/settings.json` first and dissolve afterward.